Stopping a single Claude Code mod (a plugin that changes how Claude Code looks and behaves) means disabling or uninstalling its plugin, which you do from the **Installed** tab in `/plugin`. Stopping all the mods you installed, for the length of one session only, is done at startup, and it costs you your other customizations for that session as well. The flag to start Claude Code with for this is `--safe-mode`.